A character in a webcomic has been renamed, and the continuity agent's file on her needs both a new filename and corrected text. The developer's draft copies the text to a new file and deletes the old one.

Claude Managed Agents memory stores (public beta, `agent-memory-2026-07-22`), which hold an agent's text files across sessions, do this in a single call. `client.beta.memory_stores.memories.update` changes a memory's `content`, its `path`, or both. In Python, where `mem` is the existing memory:

```python
client.beta.memory_stores.memories.update(
    mem.id,
    memory_store_id=store.id,
    path="/characters/marisol.md",
    content="Marisol carries the lantern from chapter 3 onward.",
)
```

Passing only a new `path` renames the memory. The destination has to be free: if another memory already occupies `/characters/marisol.md`, the rename fails with `409 memory_path_conflict_error`, the same error that `memories.create` returns on an occupied path.